Broken cases and wrong ground-truth labels are two faults that lower scores on a Claude eval without the model being to blame. A case with a 0% pass rate across all variants is more often broken than hard. Wrong labels, meaning incorrect expected answers, put a cap on measurable accuracy for reasons unrelated to the model. A well-known dataset is not exempt, because widely used benchmarks routinely carry meaningful label error.